Averaging comes before subtracting when a hillclimb eval report (claude-api skill, state schema v2) compares a variant with its reference. If a case was repeated three times on each side, with variant scores of 8, 9 and 7 and reference scores of 6, 7 and 5, the means are 8 and 6, giving that case a delta of 2. The same arithmetic is applied to every case that appears in both variants, and a confidence interval is then calculated across those deltas. The schema stores the outcome as a `PairedDelta`.